**New to this, so bear with me: once I add item to Claude, what can it do with my notes and to-dos?**

item's listing in the Claude marketplace shows a group of tools for each. Notes get three: `create_note`, `edit_note`, and `search_notes`. To-dos are called tasks in item, and they get four: `search_tasks`, `create_task`, `update_task`, and `delete_task`. Both groups include tools named for creating, changing, and searching, though the change tool is worded as "edit" for notes and "update" for tasks. The task group also has a dedicated deletion tool, `delete_task`, whereas the three note tools include none with delete in its name.